Businesses that wanted a Claude model adapted to their own specialized tasks got a way to build one on July 10, 2024. From that date, in preview, customers could customize the knowledge and capabilities of the model that Anthropic then called its fastest and most cost-effective. The model was Claude 3 Haiku, the method was fine-tuning with custom training data, and the place to do it was Amazon Bedrock.